**Q: My test runner prints pages of logs. Once Claude Code has looked at that output, it gets dropped from the conversation, right?**

It doesn't. In Claude Code, command output is added to the conversation just like a file that Claude has read, and it stays there for the rest of the session. Every later request includes the conversation up to that point, so those logs go out again each time. Lydia Hallie's August 14, 2026 article on getting value from Claude Code sessions gives two remedies for noisy commands: add quiet flags to them, or run them in a subagent.